**`events.send` and `EventSendParams` (Managed Agents, Rust)**

`events.send` delivers an event to a Claude Managed Agents session through the Rust SDK's beta API. It takes an `EventSendParams`, whose builder needs the session ID and a list of events, and the call is awaited. `BetaManagedAgentsEventParams::user_message("...")` builds an event that holds a user message. In the code below, `session` is a session that has already been created.

```rust
use anthropic::types::beta::sessions::events::{BetaManagedAgentsEventParams, EventSendParams};

let events = client.beta().sessions().events();
let event = BetaManagedAgentsEventParams::user_message("Write a script that prints the first 20 primes");
events
    .send(EventSendParams::builder().session_id(&session.id).events([event]).build())
    .await?;
```